Five Opus models (Claude Opus 4.5, 4.6, 4.7, 4.8, and 5), two Sonnet models (Claude Sonnet 4.6 and 5), two Fable models (Claude Fable 5 and 5.1), and two Mythos models (Claude Mythos 5 and 5.1) can run the same earlier computer use version. Among them, Claude Opus 4.5 carries deprecated status on Anthropic-operated platforms. The version is the beta tool `computer_20251124`, and each request for it must include the header `computer-use-2025-11-24`.